**A site texts a login code in the middle of a task**

A wedding planner named Imani has Claude checking dates on a venue booking site. Halfway through, the site sends a single-use login code to her phone and waits. She wonders whether to paste it into the conversation.

In the built-in browser of Claude Desktop, the side panel where Claude browses for her, Claude can present a secure sign-in form for a one-time sign-in code. A code that Imani types there is designed to stay out of the chat. Certain sites require her to type the code herself, and some organizations don't have sign-in codes available at all.

Before she enters anything, Imani reads the site name on the form to confirm it is the venue site. She should enter or approve only a code that she requested.